A backend team lead marked an issue from Claude Security as fixed on Friday, and on Monday it was open again. Nobody in the stand-up remembers touching it. A second issue has vanished altogether.

The Compliance API activity feed can explain both. `claude_security_finding_updated` is recorded when a Claude Security finding is resolved or reopened, and the one who did it is not always a person: an automated Claude Security process can do it too. In that case the activity shows a system actor, and its `service` field names the process. A finding that a user permanently deleted is recorded separately, as `claude_security_finding_deleted`.

```
GET /v1/compliance/activities?activity_types[]=claude_security_finding_updated&activity_types[]=claude_security_finding_deleted
```

A page may hold fewer than `limit` activities while `has_more` is `true`, so the lead keeps paging until it is `false`.